Priya runs a small invoicing service with a remote MCP connector, and she notices that people who find the connector in Claude often have no account with her yet. They hit her login page, see that they must register first, and leave.

Adding Claude as a sign-in option for her connector addresses this. While a Claude user adds the connector in Claude, they can create an account in Priya's application with their Claude account, or link an account they already have. Later, they use the same Claude account to sign back in.

The option is in beta and is for developers whose remote connector has a Verified listing in the Connectors Directory. Priya sets it up with an OAuth app in the Claude Console.